An overnight export of several thousand employees' token usage pauses halfway, resumes hours later and fails with HTTP 410. The developer behind it is paging through the legacy Claude Enterprise report `GET /v1/organizations/analytics/user_usage_report` with a `read:analytics` key. While `has_more` is true, the next call passes the opaque `next_page` cursor as the `page` parameter and keeps every other parameter unchanged. `next_page` is null once `has_more` is false.

```bash
curl -G https://api.anthropic.com/v1/organizations/analytics/user_usage_report \
    -H "Authorization: Bearer $ANTHROPIC_API_KEY" \
    -d 'starting_at=2026-09-01T00:00:00Z' \
    --data-urlencode "page=$NEXT_PAGE"
```

Here `$NEXT_PAGE` holds the previous response's `next_page`. A cursor can expire after the underlying data refreshes, and the request then returns 410. Pagination must restart from the first page, so the export should repeat the original request without `page`. New integrations should use `GET /v1/organizations/analytics/usage`.